Empty `workspace_id` and `workspace_ids` fields are what an archived workload identity federation rule shows in the Claude API, because archiving wipes the rule's workspace targeting. An admin who wants a record of those values should note them before archiving. The operation that empties both fields is the beta Archive Federation Rule endpoint, sent as `POST /v1/organizations/federation_rules/{federation_rule_id}/archive`.